**No schema is sent when a tool is withdrawn**

Developers who add tools by value in the Claude Messages API may expect withdrawal to mirror that format, with the full definition repeated. It doesn't. By-value `tool_definition` objects are accepted only by `tool_addition`, and taking a tool away means identifying it by reference. The decision isn't permanent, since the same tool can return later through a fresh definition or a re-offer. The block that withdraws it is `tool_removal`, placed in a system message and covered by the `inline-tools-2026-09-15` beta header.